**A note to a new teammate on our Rust grammar tutor**

Welcome aboard. Our tutor calls `claude-opus-5-6` through the Claude API Rust SDK, the `anthropic` crate, which is still in beta. Here is the part you will edit most often.

```rust
use anthropic::types::messages::{
    CacheControl, ContentBlock, EffortLevel, OutputConfig, TextBlockParam,
    ThinkingConfigAdaptive, ThinkingDisplayMode,
};

let system = TextBlockParam::new(long_system_prompt).cache_control(CacheControl::ephemeral());
let params = params
    .system([system])
    .thinking(ThinkingConfigAdaptive::new().display(ThinkingDisplayMode::Summarized))
    .output_config(OutputConfig::new().effort(EffortLevel::High));
let message = client.messages().create(params).await?;

for block in &message.content {
    match block {
        ContentBlock::Thinking(block) => println!("Thinking: {}", block.thinking),
        ContentBlock::Text(block) => println!("Response: {}", block.text),
        _ => {}
    }
}
```

The system prompt is our long sheet of grammar rules. It is wrapped in a `TextBlockParam` so that it can carry a prompt caching breakpoint, which is what `.cache_control(CacheControl::ephemeral())` adds. Notice the square brackets in `.system([system])`: the marked block is handed over in an array.

Thinking and effort are adjusted in different places. Adaptive thinking goes to `.thinking(...)`, while the effort level sits inside an `OutputConfig` given to `.output_config(...)`. Before you change the model, check which of these settings the new one accepts, because that differs between models.

The `.display(...)` call hangs off the thinking config, and `ThinkingDisplayMode::Summarized` asks for summarized thinking, which we print for debugging.

Please leave the `_ => {}` line alone during cleanups. It looks empty, but a match on `ContentBlock` always needs it because the API may gain block variants that our code has never seen.